**Slicing text into overlapping character windows in Python**

To prepare text for Retrieval Augmented Generation (RAG) as slices of up to 150 characters, each starting 20 characters before the previous one ended, loop over the string with a start index. Capping the end index with `min(start_idx + chunk_size, len(text))` keeps the last slice inside the text, and setting the start to `len(text)` ends the loop. Claude Academy's "Claude with Amazon Bedrock" course implements this as `chunk_by_char`:

```python
def chunk_by_char(text, chunk_size=150, chunk_overlap=20):
    chunks = []
    start_idx = 0

    while start_idx < len(text):
        end_idx = min(start_idx + chunk_size, len(text))
        chunk_text = text[start_idx:end_idx]
        chunks.append(chunk_text)

        start_idx = (
            end_idx - chunk_overlap if end_idx < len(text) else len(text)
        )

    return chunks
```